**Can I put an IP address in the OTLP endpoint URL for a Claude telemetry destination? Also, our gateway mounts OTLP under `/otlp`, if that matters.**

An IP address won't do; the **OTLP endpoint URL** needs a hostname. The `/otlp` prefix is fine. In the Claude Console's OpenTelemetry destination form, this field takes the base HTTPS URL of your observability platform's OTLP/HTTP endpoint, and a path prefix is allowed:

```
https://gateway.example.com/otlp
```

Stop there and leave `/v1/traces` off, because the Claude API appends that path itself. The exception is a destination with a **Traces endpoint URL** set, in which case the API uses that URL instead.